Picking up work from an earlier chat, or from another assistant, calls for a place where tasks and plans are kept that all of a person's assistants can reach. The Claude marketplace lists Taskaid for this purpose. It gives a user one personal workspace for managing tasks and planning the day, and each assistant the user connects works in that shared space, so a job started elsewhere resumes where it left off.